New Claude Cowork users need to know how to get the app, where to ask for help, and who nearby can assist with setup. An onboarding guide containing install steps handles the first need, unless a mobile device management (MDM) tool already delivered the app, in which case the organization confirms that. Announcing the support channel and office hours times meets the second. For the third, peer supporters called champions are on hand in their departments for first-time setup and questions. An organization does all three on launch day.